**`defaultModel: "sonnet"` does nothing. Why?**

*Claude Desktop on third-party (3P), recent version. Setting seems ignored.*

A family name such as `sonnet` is ignored unless some model has exactly that ID, and the same goes for a display name such as `Opus 5.5`. Use a model ID such as `claude-sonnet-5`.

If that doesn't fix it, check the other cases in which Claude Desktop disregards `defaultModel`:

* `inferenceModels`, the explicit model list, is set. Its first entry is then the default model.
* Your provider doesn't offer the model.
* You turned the model off, through the `deniedModels` list.

The key also needs Claude Desktop 20.24353.0 or later.